**Telling defaults apart from decisions**

Some policy fields, such as handoff cadence or status-on-demand signals, are not covered by any interview question in Anthropic's oncall-kit. Leaving them empty is not allowed, and neither is passing off Claude's choice as the team's. Each one receives a default tagged `(proposed)` and is called out for confirmation. Claude then posts the diff of the finished file, made from `templates/ONCALL.md`, and does not proceed until a human signs off the policy. This is how the `oncall-setup` skill closes Phase 2 and produces `ONCALL.md`.